The reels-accessible-audio-text skill is part of Instagram Reels Skills - Automations.app, a Claude marketplace plugin of instruction-only skills. It reviews five aspects of an Instagram Reel: captions, overlays, narration, sound mix and rights. According to the plugin's listing, the purpose of this review is that the Reel remains understandable on small screens and with the sound muted.